The `creating-financial-models` skill in Anthropic's claude-cookbooks repository attaches several limitations and disclaimers to its output. It warns that models are only as good as their assumptions and that past performance doesn't guarantee future results. It notes that market conditions can change rapidly and that regulatory and tax changes may impact results. Interpretation requires professional judgment, according to the skill, which also says it is not a substitute for professional financial advice.